**`filename` and `size_bytes` in file metadata**

`filename` and `size_bytes` are attributes of the result of `client.files.retrieve_metadata(file_id=file_id)`, a Files API call in the Anthropic Python SDK. The first holds the file's name and the second its size, measured in bytes. The call takes a file ID, such as one reported for a document that an Agent Skill created.

```python
client = anthropic.Anthropic()
file_id = "file_011CNha8iCJcU1wXNR6q4V8w"

file_info = client.files.retrieve_metadata(file_id=file_id)
print(f"Filename: {file_info.filename}, Size: {file_info.size_bytes} bytes")
```